**Q: Claude just told me my Tres Finance commit was triggered successfully. That means all my transactions and balances are already loaded, doesn't it?**

No. The `triggerCommit` mutation, which starts a commit (an on-chain data collection run) in Tres Finance, is asynchronous. It enqueues the job and returns without blocking until completion, so collection continues in the background after the success report. According to the tres-data-collection-commit skill in the TRES Finance plugin for Claude Code, balances typically appear within a few minutes. Full data collection, which includes transaction history, can take longer depending on history length and the number of wallets. The mutation returns a `commitId`, which lets you or another skill check the run's status later.